**Q: What values can `effortLevel` take in Claude Code, and when would I pick each?**

The setting accepts one of four strings. `"low"` applies the least reasoning and suits short, scoped, latency-sensitive tasks that aren't intelligence-sensitive. `"medium"` cuts token usage for cost-sensitive work where you can give up some intelligence. `"high"` strikes a balance between token usage and intelligence. `"xhigh"` reasons more deeply and spends more tokens to do it. For example, a cost-sensitive project could put this in `.claude/settings.json`:

```json
{
  "effortLevel": "medium"
}
```

The value acts as the default for models that have no saved effort level of their own.